**How far back local Cowork sessions can be retrieved under HIPAA**

Thirty days is the longest lookback for retrieving Claude Cowork sessions that members ran on their own computers in a HIPAA-enabled organization. A retention period below 30 days shortens the window to match that period. Anthropic captures these sessions for the organization once two things are true: HIPAA has been enabled, and the retrieval channel has been turned on. That channel is the Compliance API.